**Does paying more for a current Claude model buy a larger context window?**

No, the size limits are the same at every price. Claude Fable 5.2, Claude Opus 5.6, Claude Sonnet 5.6, and Claude Haiku 5.5 each offer a 1M-token context window and 128K max output on the synchronous Messages API, matching the legacy Claude Sonnet 5. Base prices per million tokens vary widely:

| Model | Input | Output |
| --- | --- | --- |
| Claude Fable 5.2 | $8 | $40 |
| Claude Opus 5.6 | $4 | $20 |
| Claude Sonnet 5.6 | $2 | $10 |
| Claude Haiku 5.5 | from $0.10 | from $0.50 |

The Claude Haiku 5.5 figures are "from" prices, so read them as starting rates.